`onAppSignalPanelUpdated` is a method of the Zoom Windows SDK interface `IMeetingServiceEvent` that takes one parameter, `IMeetingAppSignalHandler* pHandler`. The Windows build-errors guide in the Zoom plugin for Claude, in its listing for SDK v6.7.2.26830, says a listener class must implement it when `WIN32` is defined. The example places the override inside a preprocessor condition:

```cpp
// Required when WIN32 is defined
#if defined(WIN32)
void onAppSignalPanelUpdated(IMeetingAppSignalHandler* pHandler) override;
#endif
```